One manifest can cover teams with different settings in a Claude for M365 deployment, since values set per user win over the defaults written in the manifest. Suppose the manifest names one `aws_region`, a user's extension attribute names another, and a bootstrap endpoint returns a third: the bootstrap value is used. Without it, the attribute would apply. This follows the add-in's order of precedence at load, which is bootstrap endpoint first, then Microsoft Entra ID extension attributes, then manifest parameters.